**Q: How does the claude-code dedupe command search? One query?**

No, the search is spread across several agents. In the anthropics/claude-code repository, `.claude/commands/dedupe.md` has Claude first check that the issue is eligible for deduping. Two steps follow. Claude uses an agent to view the GitHub issue and asks that agent to return a summary. Then Claude launches 5 parallel agents, which search GitHub for duplicates of the issue working from the summary.

Those five agents are meant to vary their methods: the command tells Claude to have them search "using diverse keywords and search approaches". Their work comes before the later steps, in which candidates are filtered and posted.